**Briefing: Period-Over-Period Comparisons Under `/validate-data`**

**Subject.** The `/validate-data` skill, from the data plugin in Anthropic's knowledge-work-plugins GitHub repository, reviews analyses before stakeholders see them. This briefing gathers its guidance on comparing metrics across time.

**What the checklist requires.** The date alignment item among the skill's calculation checks calls for compared periods of equal length, with partial periods left out or flagged. Two neighboring items affect any rate tracked over time. The denominator must be the correct one and non-zero. The aggregation must be sound as well: GROUP BY lists all non-aggregated columns, and the aggregation level fits the grain of the analysis, that is, the unit each row stands for.

**Risk one: unfinished periods.** Incomplete period comparison means measuring a partial period against a full one. A month still in progress is set beside the whole previous month, or signups counted on a Wednesday are set beside an entire prior week. The skill advises filtering to complete periods, or else matching on same day of month or same number of days.

**Risk two: clocks that disagree.** Timezone mismatches occur when data sources use different timezones and fall out of alignment. Event timestamps may be in UTC while user-facing dates are in local time, or daily rollups may use different cutoff times. The skill says to standardize every timestamp to one timezone before analysis, recommends UTC, and asks that the chosen timezone be documented.

**Risk three: definitions that move.** Denominator shifting means the denominator differs from one period to the next, leaving the rates incomparable. Churn can change because "active" was redefined, and conversion can improve because "eligible" users are now counted another way. Definitions should be held consistent across every compared period, and any change should be noted.